`permissionExplainerEnabled` is a removed Claude Code global config key. It was dropped in v2.1.257 along with the `Ctrl+E` command explanation on Bash and PowerShell permission prompts, and setting it does nothing on current versions. On v2.1.256 and earlier it was a Boolean that defaulted to `true`. Pressing `Ctrl+E` on such a prompt displayed a model-generated explanation of the command, and a value of `false` disabled that shortcut.